**Five minutes or twenty: how soon session storage comes back**

Deleting a self-hosted Claude Managed Agents session on Kubernetes usually releases its storage within 20 minutes. Archiving the session once its turn has ended is typically quicker, at about 5 minutes, and the same figure applies when an error ends the session. The disappearance of the sandbox pod releases nothing, because the files have to be there when the session's next message arrives. The storage in question is the session's `/workspace` volume, 10 GiB by the chart's defaults, and the dispatcher is the component that deletes it.